Internal mode of the `status` skill, in the legal-clinic plugin of Anthropic's anthropics/claude-for-legal repository, produces a summary for the supervising professor. It covers the procedural posture (where the case is in its life), what has been done since the last check-in, upcoming deadlines and hearings, issues needing professor input, and the student's assessment. Upcoming items go in a table:

```markdown
| Date | What | Action needed by |
|---|---|---|
| [date] | [deadline/hearing] | [date] |
```